The frontend in a Zoom Realtime Media Streams (RTMS) architecture is optional, according to the `zoom-rtms` skill in the partner-built Zoom plugin (anthropics/knowledge-work-plugins). Where one exists, it can be a Zoom App SDK app or a web dashboard. Its role is to consume stream data that the backend has already processed, delivered over a backend transport such as WebSocket, SSE or another mechanism.